`event.type` is the field that Python streaming code branches on when it handles a Claude API response event by event. The Anthropic Python SDK's `messages.stream()` helper allows this through `for event in stream:`. The branching matters because Claude may return text, thinking blocks or tool use, and each content type should be handled appropriately.

```python
with client.messages.stream(
    model="claude-opus-5-6",
    max_tokens=64000,
    messages=[{"role": "user", "content": "Analyze this problem"}]
) as stream:
    for event in stream:
        if event.type == "content_block_start":
            print(event.content_block.type)
```